A Tres Finance commit, which collects on-chain data for a set of wallets, can partly fail: it may succeed for some wallets and fail for others. The top-level `status` and `message` fields returned by the `triggerCommit` mutation give only the summary. Deeper diagnostics are found in the TRES UI, under Data Collection logs. This caveat is noted in the `tres-data-collection-commit` skill of the TRES Finance plugin for Claude Code.